A fitness-coaching app turns Claude API betas on through a feature flag that is evaluated separately for every call. Now and then a refused request and its retry land on different sides of the flag, and the retry returns:

```text
fallback_credit_token: request body (including render-shaping fields such as tool_choice/thinking) does not match the original refused request
```

The wording blames the body, but betas are part of the match. Fallback credit (itself a beta, header `fallback-credit-2026-07-01`) checks the retry against the refused request before redeeming the refusal's token, and a beta present on only one of the two can fail with this same message. The app should record the betas used on the first call and send the same set on the retry. Logging both `anthropic-beta` headers next to both bodies exposes the difference.